A platform engineer named Kofi wants three things from the Claude job in his team's repository: a short run, a specific model, and an MCP configuration file loaded. He wonders whether each wish needs its own line in the workflow file.

One line covers all three. The Claude Code GitHub Action, which runs Claude Code inside GitHub Actions workflows, takes several CLI arguments together through its `claude_args` input. Kofi lists them in a single quoted string under the step's `with:` key:

```yaml
claude_args: "--max-turns 5 --model claude-sonnet-5 --mcp-config /path/to/config.json"
```

Here `--max-turns 5` caps the conversation at five turns, `--model claude-sonnet-5` chooses the model, and `--mcp-config` points to the MCP configuration. He substitutes his own path for `/path/to/config.json`.